Step 6 of the earnings-analysis skill's workflow, found in the earnings-reviewer plugin of Anthropic's financial-services repository, is the segment, geographic and product analysis. It examines performance by business segment (if the company has multiple segments), by geography (North America, Europe, China and so on), by product category, and by channel (retail, wholesale, e-commerce). The step identifies what outperformed expectations, what underperformed, how trends compare with prior quarters, and what management said about the outlook for each area.